A developer supporting a real estate firm's listings tools is replacing the signing authority on the company's tunnel. claude.ai answers with "Limit of 2 certificates reached". He is puzzled, since one of the two listed entries expired a while ago.

Expiry doesn't free a slot. An MCP tunnel in Claude Enterprise holds at most 2 certificate authorities (CAs), the authorities that sign the proxy's server certificate. The count includes every CA certificate that hasn't been revoked, expired ones too. Hitting the maximum appears in one of two ways: claude.ai displays that message, or setup fails at the limit.

To make room, he needs the expired CA revoked, because revoked certificates are outside the count. With one unrevoked CA left on the tunnel, there is space for the new one.